**Design note: rolling out and maintaining an "Ask the Company" agent**

**Goal.** Give engineers plain-English, cited answers over the wiki, code and data warehouse, using an agent built in Claude Cowork along the lines of the Claude Academy use case "Build an 'Ask the Company' agent."

**Gate.** Packaging and publishing wait until Claude answers the test questions well.

**Packaging.** The working task becomes a skill through a request that names it: "Make what we've done in this task so far into a skill called /ask-the-company." The builder reviews the result and saves it if Claude has not done so already.

**Distribution.** Publishing the agent as an artifact gives anyone in the organization a single link for asking. Sharing the skill workspace-wide means all engineers draw on the same sources, confidence rules and routing table, the reference files that tell Claude where to look and who to point to.

**Feedback loop.** A weekly scheduled task records where the agent falls short so that the platform team can fill the gaps. Create it by opening Scheduled in the sidebar or by asking Claude:

```text
Set up a scheduled task for every Friday at 4pm: list the questions /ask-the-company couldn't confidently answer this week, group them by topic, and write them to Platform/ask-company/gaps-<week>.md with a suggested owner for each.
```

**Constraint.** When the task uses a folder on someone's computer, Claude can access it only if that computer stays on and awake with the Claude desktop app open.